`requires_action` at the session level means that a thread of a multiagent Claude Managed Agents session has a pending tool ask. It can appear even when a different thread is at `budget_reached`, paused on the session's spend cap, because the pending ask outranks the cap. The client answers the ask as usual. Settle events, which resolve in-progress work (for example `user.tool_confirmation`), are not blocked by the budget.